An operations engineer at a company that builds tutoring software turns on Enterprise Frontier Safeguards (EFS) for a Claude Platform workspace. She has heard that this produces a record of when Anthropic staff touch the data. An hour later she sees no entries and wonders whether to disable the record and enable it again.

The record is Access Transparency, which logs the occasions when Anthropic personnel access covered data. Enabling EFS on a workspace switches Access Transparency on for that workspace, and the change is permanent, so toggling it isn't possible. An empty record at the one-hour mark also doesn't show a fault or prove that no access took place: Access Transparency might capture nothing for as long as 2 hours after it's activated. She should read that initial window as a possible gap in recording.